Reaching external tools and data is one problem for Claude, and knowing the procedure for using that reach effectively is another. Model Context Protocol (MCP) addresses the first, and skills address the second. Since the problems differ, Anthropic's position, stated in December 2025, is that skills are not a substitute for MCP. The company says in its article on skills and MCP servers that most powerful workflows draw on the two together.